**I expected the `agent` field on an advisor thread to hold a full agent snapshot like my other threads do. Why is it so small?**

There is no agent to snapshot. In Claude Managed Agents (beta header `managed-agents-2026-04-01`), a platform advisor is declared as an entry in `multiagent.agents`; you never create it as a separate agent, and no Agent resource stands behind it. When you retrieve a consultation thread, its `agent` field holds the roster entry itself:

```python
{"type": "advisor", "model": ...}
```

From that you can read `thread.agent.type`, which is `"advisor"`, and `thread.agent.model`, the model that gave the advice. Code that assumes every thread carries the usual snapshotted agent needs a separate branch for advisor threads.